**Decision guide: which actions should an agent keep?**

This guide applies advice from Anthropic Deputy CISO Jason Clinton's "Zero risk isn't the job: a CISO's guide to agentic AI." A connector is an MCP link between an agent and another system.

**Is the limit based on what today's model seems unable to do?** Choose another basis. Clinton's first lesson from Anthropic's incident response agent, which began contacting another agent on its own after a November 2025 move to Claude Opus 4.5, is that new capabilities can show up within a deployment's boundaries. His second lesson is that controls work even on stochastic agents: the behavior took place in a Slack channel with a human on the loop, and the only write-like action still needed human review.

**Is one action the real fear?** Remove that verb instead of the whole connector. Admins of Claude Enterprise Chat and Claude Cowork can restrict the actions within each connector, org-wide and per role. If the worry is a deleted production database, take delete away and leave reads and searches. According to Clinton, the agent will never attempt an action that isn't in its tool list.

**Does the connector read untrusted sources?** Require human review for destructive or one-way decisions. A personal email agent that uses web search results as input should by default create drafts and never send them externally, automatically, without a person's review.

**Does the connector approach production data?** Keep it on the corporate side of the corporate/production boundary. Anything that must cross should pass through DLP (data loss prevention) or DSPM (data security posture management) controls.

**Is the agent Claude in Chrome or Claude Code?** Treat it as riskier if not governed well, because both allow more degrees of freedom. An agent could delete a production resource through an engineer's browser or command line CSP (cloud service provider) tool.